**Rep count**

The rep count sets how often each prompt is repeated when a Claude-powered app is scored on an eval. Model outputs vary between runs, and repetition tightens the score estimate, which pays off most on a small set or when the budget has room. Above one rep, results take the form "k of N reps passed" in place of a single pass/fail. Only re-sampled noise shrinks: a runner that reuses a once-built generated artifact across reps leaves its build variance untouched.